ToolUniverse, according to its listing in the Claude marketplace, standardizes how large language models (LLMs) interact with tools. The listing says that it integrates more than 600 resources of four kinds: machine learning models, datasets, APIs, and scientific packages. Three uses are named for these resources, which are data analysis, knowledge retrieval, and experimental design.